At most one tool: that is the cap a developer can impose on Claude when, for example, the application's tool runner is written to handle a single tool call at a time. The Claude API gained this control on October 3, 2024, when the ability to switch off parallel tool use was added. To apply it, put the following setting in the request's `tool_choice` field:

```
disable_parallel_tool_use: true
```